A catering company's order pipeline has three stages: Claude reads the event brief, a script computes ingredient quantities, and another script books the delivery van. The prompt spells out the expected fields carefully, yet now and then the guest count is absent or comes back as a word, and the quantity script fails.

Structured outputs on Claude Platform were made for this kind of chain, where code parses Claude's answer and a single missing field can break the next step. The developer specifies a schema, and Claude's responses follow it. The feature suits cases where careful prompting still yields invalid JSON, missing fields, inconsistent types or other schema violations.

With JSON outputs, the schema goes in `output_config.format` with `type: "json_schema"`, and the JSON comes back in the response's text content block. A mismatch remains possible in rare cases. On models later than Claude 5.5, a stop reason can signal it.